Logging, request annotation and other interceptors registered on an Anthropic SDK client keep working after you swap the component that sends requests. The reason is position: the HTTP client sits at the end of the chain, receiving a request once all middleware has finished its outbound "before" code. Supplying your own HTTP client, such as through `HttpClient` in C# or `option.WithHTTPClient()` in Go, therefore leaves middleware in the request path.